**My Claude app feels slow whenever a request needs several independent tool calls. What would a batch tool save me?**

It saves round trips. A batch tool is a tool you define that lets Claude send a list of other tool calls at once, and the Claude Academy course "Claude with Google Cloud's Vertex AI" teaches it as a workaround for Claude making calls one response at a time.

When Claude uses it, the conversation shrinks to three parts: one request from the user, one response from Claude containing the batch tool call, and one follow-up carrying all the results. Without it, Claude often makes a call, waits for the result, and only then makes the next. Removing that back-and-forth reduces latency and makes the application more efficient.